Claude Enterprise allows an organization to use customer-managed encryption keys (CMEK) and Claude Code ZDR (zero data retention) together. Claude Platform has a different rule for its legacy arrangement: there, CMEK and legacy zero data retention (Legacy ZDR) can't share a workspace. Whether CMEK combines with ZDR thus depends on the product and on the kind of ZDR involved.